**I've pulled QoS summaries for Zoom meeting participants before. My guess is that webinars have their own parallel endpoint in the same group. Is that right?**

Yes. The Zoom QSS API has a separate webinar operation, filed under the Dashboards tag alongside the meeting one:

```
GET /metrics/webinars/{webinarId}/participants/qos_summary
```

In the QSS reference of the Zoom plugin for Claude (GitHub repository anthropics/knowledge-work-plugins), its summary reads "List webinar participants QoS Summary" and its operation ID is `dashboardWebinarParticipantsQOSSummary`. Compared with the meeting path, `/metrics/meetings/{meetingId}/participants/qos_summary`, the webinar path has `webinars` in place of `meetings` and takes `{webinarId}` in place of `{meetingId}`. Those two operations are the whole Dashboards tag in this inventory.